**Q: When a Server Card asks for my API key, will the MCP Inspector show it on screen or in CLI output? I share my terminal while pairing.**

Mostly it stays hidden, with one exception. When you import into the MCP Inspector (v2) from a Server Card or a pasted `server.json`, a header or URL variable that the remote declares secret becomes a masked field, and its value is masked in the URL and header preview as well.

In the CLI, a value the card declares secret is masked in `--server-card` input errors and in the error envelope of any later failure, wherever it sits in the URL. The exception is success: the output of a successful method isn't masked, so be careful when that output is on a shared screen.